# Decision Guide: HTML or an External URL for an MCP Apps Interface?

A developer adding an interactive UI to a Model Context Protocol server may already have a web app and wonder whether to embed it by URL. This guide follows SEP-1865 (MCP Apps, created 2025-11-21, Final status), which records the design as accepted. The current specification is authoritative for anything changed later.

**Do you need a UI at all?** MCP Apps is an optional extension to the core protocol. A server or client that does not adopt it keeps working without any changes, and the extension must be explicitly negotiated between client and server before it is used.

**If you do, plan on HTML.** The minimum viable product (MVP) of the extension covers HTML only, with the content type `text/html;profile=mcp-app`. The authors gave five reasons:

1. HTML is supported everywhere and well understood.
2. Its security model, the standard iframe sandbox, is the simplest one.
3. Screenshots or previews can be generated from it, for example with html2canvas.
4. It is enough for most of the use cases that had been observed.
5. It sets a clear baseline for later extensions.

**If you hoped to embed a regular app by URL,** know that external URLs were left out of the MVP as a content type. They are among the easiest types for a server to adopt, precisely because an ordinary app can be embedded. The authors deferred them over concerns about model visibility, the inability to screenshot the content, and the review process. The SEP adds that its `externalIframes` capability may effectively support them.

**Design for the sandbox.** All UI content in MCP Apps runs in sandboxed iframes with restricted permissions, a mitigation for displaying interactive content from servers that might be untrusted.